`pivot.claude.ai` is the host of the Claude for M365 Office add-in, and every deployment must allow it. In third-party platform (3P) deployments, where inference goes to an LLM gateway, Amazon Bedrock, Vertex AI, or Microsoft Foundry, it serves the task pane UI, analytics, and telemetry. In Anthropic API (1P) deployments, where users sign in with Claude accounts, it does those jobs and also handles icon search through Microsoft's icon service, skill downloads, and the WebSocket relay for dictation audio.